**Q: I'd guess the bolt.new team traded first impressions of Claude Opus 4.6 right away in Slack. Is that how their early testing went?**

Not quite. For its early access to Claude Opus 4.6, bolt.new did set up a dedicated Slack channel, but the team deliberately avoided sharing impressions early so that testers wouldn't bias each other. Anthropic's February 9, 2026 article says bolt.new paired hands-on stress testing with its automated eval platform, a system that tests build quality, bug fixing, codebase understanding and design aesthetics. By the end of the first day, the team had a shared doc full of deployed test apps and specific observations.